# Questions and answers: scheduled tasks and Microsoft 365 write approvals

These answers cover the write tools of the local Microsoft 365 connector in Claude Desktop 20.12914.0 or later, apart from the eleven tools (the eight send tools, `outlook_delete_event`, `outlook_respond_to_event`, and `outlook_set_vacation`) that offer no lasting approval.

**Does an approval given in a task or chat reach scheduled runs?**
**Allow for this task** stops at the end of that task. **Allow for all tasks** covers later tasks and also scheduled task runs in the Claude tab, unless the administrator has set `mcpScheduledTaskApprovalLifetimeDays`.

**Do scheduled tasks in the Code tab work the same way?**
They are stricter. An approval during such a run is valid for that run only, and an **Always allow** from some other Code session is not counted.

**How can an administrator stop approvals from outliving a task or Code session?**
Setting either `mcpWriteToolsAlwaysAllowEnabled` or `mcpPersistentAlwaysAllowEnabled` to `false` does it, and this should happen before devices update. An **Always allow** that a user already gave in a Code session then goes unused.

**What if the change comes late?**
With only `mcpWriteToolsAlwaysAllowEnabled` set after devices have updated, a gap remains: scheduled tasks in the Claude tab still rely on each **Allow for all tasks** that users granted before the change.

**Do these keys make Claude prompt in every mode?**
They don't. Neither key adds a prompt in Auto mode or bypass permissions mode, and a Code session in bypass permissions mode calls these write tools with no prompt. Setting a tool to `"ask"` in the connector's `toolPolicy` makes Claude ask before every call in every mode.